A login-first email match occurs when a Claude sign-in, during sign-up from your connector (beta), returns an email address that belongs to an existing account that the person must log in to before it can be linked. Your authorization server keeps Claude's saved authorization request and asks for a new login. A login to the matching account lets you link it and continue at your permission screen. A login to any other account means that you don't link.